Discovery-order exposition is the name that the presentation guide of Anthropic's math-olympiad skill (`presentation_prompts.md`) gives to a proof that recounts how it was found. The guide's sample phrasing is "First I tried X, which led me to notice Y…". The presentation agent, which rewrites a proof after it has been verified correct, is expected to catch this pattern and state Y directly. The reason given is that the reader doesn't care about the path the discoverer took.